**Q: From what I can tell, the claude-cookbooks RAG example tests retrieval separately from the whole pipeline, with a different config for each. Have I got that right?**

You have. Anthropic's Retrieval Augmented Generation (RAG) cookbook orchestrates its Promptfoo evaluation through YAML config files and splits the logic between two of them. `promptfooconfig_retrieval.yaml` evaluates the retrieval system in isolation, while `promptfooconfig_end_to_end.yaml` evaluates end-to-end performance. Both files define prompts, providers and tests. You pick the evaluation you want by passing one of the two file names to the `-c` option of `npx promptfoo@latest eval`, run from the cookbook's `evaluation` directory.